**Any downside to `low` effort for an overnight refactor on Claude Fable 5.2?**

One to plan for: the job is more likely to stop early. On long, multistep tasks, Claude Fable 5.2 sometimes ends a turn before the work is done. The turn might close with a list of what remains, with an offer to continue, or with a stop at an ordinary obstacle. This happens more often at `low` and `medium` effort, the two lowest of the five levels that control thinking depth.

"More often" means the higher levels aren't exempt. An unattended run shouldn't treat the end of a turn as proof that the refactor is finished. The API default for Claude Fable 5.2 is `high`.